**Quick answers versus finished files in unified Claude**

*I assumed that merging chat with Cowork means every little question turns into a big project. Is that right?*

No. The unified Claude experience, where chat and Claude Cowork live in the same conversation, handles both sizes of request. Ask something small and Claude answers it the way it does in chat. Hand over more complex, multi-step work, such as research, a report, a spreadsheet, or a presentation, and Claude takes that on and returns the work as finished files that you can edit. This applies to accounts that have the unified experience: Pro, Max, and Ultra plans, plus Team and Enterprise plans with **Chat and Cowork unified** turned on.